Who supplies an agent determines its kind in a Claude Managed Agents workflow run (beta), the execution of an agent-written program that coordinates many agents. If the program defines the agent itself, it is an inline agent. If you list the agent in the configuration, it is a predefined agent. That list belongs to `workflows` and is named `predefined_agents`, written `predefinedAgents` in the Java and PHP SDKs and `PredefinedAgents` in the C# and Go SDKs, where the parent is `Workflows`.